A DevOps engineer keeps a hand-edited spreadsheet of the GitHub accounts connected to her company's Claude organization, and it keeps going stale. She wants a script that matches each connection with its later removal.

The Claude Compliance API feed (`GET /v1/compliance/activities`) supplies the key. Both `github_app_installation_linked` and `github_app_installation_unlinked` activities carry a required `github_installation_id`, the numeric GitHub ID of the installation of the Claude GitHub App or Claude Approvals GitHub App. Because it is always present, her script matches on it. Two optional fields fill the readable columns: `github_account_login`, the login of the GitHub organization or user account that the App is installed on, and `github_account_type`, which is "Organization" or "User" as reported by GitHub. Either may be missing or null. An excerpt with sample values:

```json
{
  "type": "github_app_installation_linked",
  "github_installation_id": 48213377,
  "github_account_login": "acme-infra",
  "github_account_type": "Organization"
}
```